**Choosing a role for a self-hosted worker**

A logistics company is deploying a process that executes a route-planning agent's tools in its own sandbox. Starting from the smallest role available, the developer granted `roles/claude.viewer`. The process can read sessions, yet it receives HTTP 403 errors when it asks for jobs.

On Claude Models on Google Cloud (Anthropic managed), such a process is a self-hosted sandbox worker, and Viewer is too narrow for it. That role contains only `get` and `list` permissions on workspace resources. It lacks `environments.processWork`, needed to poll for and acknowledge work items, and `sessions.update`, needed to send tool results.

Both `roles/claude.user` and `roles/claude.admin` include every permission that a worker needs. `roles/claude.user` is the smaller of the two, since Admin adds permissions checked on the Anthropic organization, such as `externalKeys.*`. Grant the role on the Google Cloud project.